`client.beta.files.retrieveMetadata(id)` is the SDK method for the Get Metadata operation of the Claude Platform Files API, which Claude Managed Agents uses for session resources and output files. It takes a file ID and gets that file's metadata. The HTTP form is `GET /v1/files/{id}`, where `{id}` identifies the file. In TypeScript:

```ts
const metadata = await client.beta.files.retrieveMetadata(id);
```